**SDKs all mirror the REST API, right? So for a Claude Managed Agents field I can't find a Java example of, I'll just camel-case the JSON name and move on.**

Don't rely on that. cURL request shapes are not a dependable guide to the Anthropic Java SDK's Claude Managed Agents bindings, and another language's SDK isn't either. The caution covers classes, methods, namespaces, fields and behavior alike.

The Java names show why guessing is risky: limited networking is built with `BetaLimitedNetworkParams` from `com.anthropic.models.beta.environments`, and a typed agent reference uses `BetaManagedAgentsAgentParams`. When you need a binding that you haven't seen in a Java example, confirm it in the Java SDK repository or on the relevant docs page before writing the call.